`/competitive-brief` and `/performance-report` are two of the seven slash commands in Anthropic's Marketing plugin, hosted in anthropics/knowledge-work-plugins. The first, `/competitive-brief`, researches competitors and generates a positioning and messaging comparison. The second, `/performance-report`, builds a marketing performance report containing key metrics, trends and optimization recommendations.